An attempt that cost $0.041 USD in tokens on the older model cost about $0.010 USD on the newer one, and the pass rate rose from 62% to 93% of attempts. Those figures come from Anthropic's test of Claude Haiku 4.5 (as served) and Claude Haiku 5.5 (at `medium` effort) on its Claude Managed Agents task set. Counted per passed attempt, Claude Haiku 5.5 cost about 84% less. Each model was run only once, so the numbers rest on single runs.